Gordon is a bookkeeper who reconciles client exports through a dozen fiddly steps that must come out the same way every time. He suspects written directions alone won't be dependable enough, and he cannot program.

A Claude skill, a reusable playbook for a workflow, can contain scripts for this. Scripts are executable code files that Claude can run to handle complex operations more reliably than instructions alone. Gordon does not need to write them. When he creates the skill through conversation and describes tasks that need scripts, Claude recognizes them and creates the code automatically. His job is to explain the reconciliation steps clearly, including which operations need to happen consistently. Claude generates the code and packages it into the skill file along with the instructions.